**Continuing a dashboard analysis in another tool**

Deeper analysis of a dashboard built by Claude can continue in one of eight tools named by Anthropic on October 8, 2026: Amplitude, Grafana, Hex, Mixpanel, Omni, Perplexity, PostHog, and Sigma. Four more destinations, Databricks Genie, Looker, monday.com, and Tableau, were described on that date as coming soon. The dashboard is sent directly from Claude to the chosen tool. This hand-off is part of Claude Dashboards, which Anthropic presents as working alongside a company's business intelligence (BI) and analytics tools.